**Q: The Claude API shows 15 models for task budgets while Google Cloud and Foundry on Anthropic show 14. What's the odd one out?**

Claude Mythos Preview. For task budgets (beta), it is listed on the Claude API and nowhere else. Remove it from the Claude API list and you have exactly the 14 models shared by Claude Models on Google Cloud (Anthropic managed and Google managed) and Microsoft Foundry (hosted on Anthropic).

The name can mislead, because those platforms do list Claude Mythos 5.2, Mythos 5.1 and Mythos 5. Only the Preview model is missing. To give `claude-mythos-preview` an advisory token budget for an agentic loop, call the Messages API on the Claude API with `output_config.task_budget` and the `task-budgets-2026-03-13` beta header.